**Q: I assumed the connector list inside Claude was the only place to find MCP servers. Is there anything beyond it?**

There is. Outside of Claude, an ecosystem of MCP servers is available on the open-source MCP Registry, as Anthropic notes in its October 31, 2025 article "What is Model Context Protocol?" MCP stands for Model Context Protocol, an open standard for how LLMs communicate with external systems, and an MCP server is how an application makes its tools and data available to AI. Within Claude, the MCP servers you connect to are called Connectors. The MCP Registry is the place Anthropic points to for servers beyond Claude.